**Which endpoint tags the projects where Claude coordinates work in one long conversation?**

*First week with this. My team uses that newer style of claude.ai project, and I can only find calls that seem meant for the chat-bundle kind.*

You've already found the right calls. The Admin API project tag endpoints, in beta for eligible Claude Enterprise organizations, serve both kinds: classic projects, which bundle chats, and projects in the new projects experience, which is the style you describe. The IDs differ: classic ones start with `claude_proj_`, and yours start with `chan_`. In the Python SDK, pass your `chan_` ID in place of the first argument:

```python
client.beta.organization.apps.projects.tags.update(
    "claude_proj_01KGp4eZNug9ri4kE35RSppq",
    tags={"cost_code": "CC-4410", "team": "research"},
)
```

Excluded projects, such as those protected with trusted devices or deleted ones, return a `404` error.